**Q: I asked Claude in the VS Code chat panel which files I have open and it couldn't list my tabs. Is there a setting behind this?**

Check the Attach Open File setting of the Claude Code VS Code extension. While that setting is off, Claude can't list your open tabs, so turn it on if you want Claude to see them.

If Attach Open File is already on, look at the other common causes. Tab access is unavailable on Amazon Bedrock and in other sessions that skip feature flags, which can apply when you use a third-party provider or have turned off telemetry. It's also unavailable when the `claudeProcessWrapper` extension setting is set.